**Rescheduling a Managed Agents deployment from a shell with gcloud**

Setting a new cron schedule on a deployment through Google Cloud (Anthropic managed) takes three shell variables, all of them in the URL: `ANTHROPIC_GOOGLE_CLOUD_PROJECT`, `ANTHROPIC_GOOGLE_CLOUD_WORKSPACE_ID` and `DEPLOYMENT_ID`. The bearer token needs no variable, because a `gcloud` command produces it inline from application default credentials.

```bash
curl https://claude.googleapis.com/v1/projects/$ANTHROPIC_GOOGLE_CLOUD_PROJECT/locations/global/workspaces/$ANTHROPIC_GOOGLE_CLOUD_WORKSPACE_ID/invoke/v1/deployments/$DEPLOYMENT_ID \
    -H 'Content-Type: application/json' \
    -H 'anthropic-version: 2026-10-21' \
    -H 'anthropic-beta: managed-agents-2026-04-01' \
    -H "Authorization: Bearer $(gcloud auth application-default print-access-token)" \
    -d '{"schedule": {"expression": "0 9 * * 1-5", "timezone": "America/Los_Angeles", "type": "cron"}}'
```

The operation behind this request is the beta Update Deployment endpoint, `POST /v1/deployments/{deployment_id}`.